**When the answer lives in another system**

A scheduling assistant built on the Claude Messages API is asked which meeting rooms are free this afternoon. That information sits behind the company's room-booking API rather than in the conversation. For Claude to reach an external service or API such as this one from within the Messages API, the developer has to give it tools. The Claude Platform feature for doing so is called tool use.